# Glossary: Four Terms from Prompting Agentic Claude Systems

These entries follow Anthropic's prompting guidance for current Claude models, including Claude 4.6 and later models and Claude Haiku 4.5. Entries that concern particular models name them.

**Computer use.** Work in which Claude interprets screenshots and UI elements of an interface. The vision improvements in Claude Opus 4.5 and Claude Opus 4.6 carry over to it, so these two models interpret what is on screen more reliably than previous Claude models.

**Grounded answer.** A response about a codebase that rests on the code itself. Claude's latest models hallucinate less and give more accurate, grounded answers. To encourage this further, Anthropic's sample prompt in `<investigate_before_answering>` tags prohibits claims about code ahead of investigation, unless Claude is certain of the correct answer, and closes by asking for "grounded and hallucination-free answers."

**Prompt chaining.** Dividing a task into API calls that run in sequence. Adaptive thinking and subagent orchestration let Claude handle most multistep reasoning internally, which leaves two situations where an explicit chain remains useful: you need to inspect the intermediate outputs, or you need to enforce a specific pipeline structure.

**Temporary scratchpad.** A file, frequently a Python script, that Claude's latest models may create for testing and iteration before they save the final output. Such files can improve results, particularly in agentic coding. A developer who prefers fewer leftovers can instruct Claude to delete any temporary files, scripts, or helper files once the task ends.